Close agreement with human experts is what a grading model should show before it takes over free-text answers in an eval of Claude models, since code can't verify that work. To measure it, pick a handful of answers you saved, grade them personally, and set your results against the verdicts from the LLM judge, as the grading model is called. Any disagreement is a signal to clarify the rubric of grading rules and rerun the judge. This practice is called hand-grading a sample.